An order-lookup agent receives a response in which Claude calls a tool, and it now has to return the tool's output. On a Claude API message thread (beta), the server has stored the response with the `tool_use` block, so the agent doesn't send it back; starting `messages` with the previous response returns an error. The next request holds a `user` message with the `tool_result` blocks. It is a continue request, and the `id` of the tool-calling response goes in `previous_message_id`.